# Workflow runs, schedules and the quiet agent

An unpaused agent on a self-hosted Claude Managed Agents server is mostly passive. Each of its own sessions sits still until it receives a message or the answer to an open call. Open calls do exist at that point, since custom tool calls and calls awaiting approval can remain open even when the agent's status is `paused`. This passivity has three exceptions.

**A workflow run ends.** When one of a session's workflow runs finishes after the unpause, for instance by reaching its time limit, the agent can begin a turn that no message prompted. Runs that paused together with the agent deserve attention here. Unpausing the agent does not resume them, yet the time they spend paused is charged against their time limits.

**A schedule fires.** The agent's scheduled deployments go back to starting sessions once the agent is active.

**A coordinator calls.** A coordinator is an agent that uses this one as a subagent. Its session has no need to wait and can run the agent's work immediately.

For runs and schedules, an operator decides before unpausing what should survive:

- An unwanted scheduled deployment is paused or archived.
- To keep a run's ending from triggering a turn, the operator ends each session's runs and then waits until they have dropped off the list of open runs.
- A run worth keeping is left paused. After the unpause, the operator sends the run's session a message asking the agent to resume it, which is how a paused run continues.